**I run ads for a small shop and I'm nervous about letting an AI loose in my account. If I install Meta Ads Skills by PaidSync.ai, I assume I have to give it live access, and then it just starts changing things?**

Neither assumption matches what PaidSync.ai describes. Live access is optional: the Meta Ads Skills by PaidSync.ai plugin can work from your Ads Manager exports, or it can work live through the PaidSync connector bundled with it. As for changes, PaidSync.ai's listing on the Claude marketplace says that the skills ask for your approval before any change.